Getting copy that sounds like one brand yet suits five different channels depends on what the request tells Claude. In Claude.ai, the request should identify the piece being reworked, spell out each desired format (say a LinkedIn carousel, Twitter thread, 5-email nurture sequence, podcast talking points and infographic outline), and state both goals: brand cohesion and platform fit. Adding a line such as "review past work in my Google Drive's 'Social' folder" gives Claude examples of the voice. Claude Academy uses this structure as its example prompt for adapting content across platforms.